**An "update" in which the number stayed the same**

Aisha wrote a bot that posts "budget changed" to her team's channel whenever the organization's spending ceiling is edited. Twice it posted although the amount was unchanged.

The bot reads Anthropic's Compliance API activity feed (`GET /v1/compliance/activities`), where `platform_spend_limit_updated` covers three cases for an org-level spend limit: its amount was changed, it was snoozed, or its snooze was removed. The optional boolean `ignore` tells whether the limit is being snoozed (ignored), and it is unset when the amount changed. A snooze looks like this excerpt:

```json
{
  "type": "platform_spend_limit_updated",
  "ignore": true
}
```

Aisha now branches on that field. When `ignore` holds a boolean, the bot reports on the snooze. When it is unset or null, the bot looks for a new amount in `limit_usd`, given in USD cents.